**Q: Where do I upload my deployment script so Anthropic can execute it when the agent picks that tool?**

For a custom tool there is no upload, because your own program runs it. In Claude Managed Agents (beta, header `managed-agents-2026-04-01`), the session's event stream delivers an `agent.custom_tool_use` event with three things you need: `name` says which tool, `input` holds the arguments, and `id` identifies this call. In Python, hand `event.input` to your code, then return `event.id` with the outcome:

```python
text = run_deploy(event.input)  # Your own code
client.beta.sessions.events.send(
    session_id,
    events=[
        {
            "type": "user.custom_tool_result",
            "custom_tool_use_id": event.id,
            "content": [{"type": "text", "text": text}],
            "is_error": False,
        },
    ],
)
```

With async tools, run these steps in a background thread so the stream keeps being read. Starting a tool without checking its permission outcome is suitable only for tools on `always_allow`.